**Worked example: connecting four tools for one Slack channel in Claude Tag**

Priya is a channel manager for `#revenue-ops`, where the team wants Claude to work with an internal billing API, an older reporting service, Salesforce and a GitHub repository.

She starts on the channel's Configure page. The option to add a connector appears there only for people who can manage Claude's setup for that channel or for the whole organization, and channel managers can do so for their assigned channels. Her teammate Tom, an ordinary member, sees the channel's connectors on the same page but can't add one.

**Billing API.** It isn't in the **Add a connector** list, which covers only common services. Since any app with an API can be connected, it goes in through **Custom connector** at the bottom of the list. The API authenticates with an API key, so the **Credential type** is **Bearer**, the type for API keys and OAuth bearer tokens that suits most SaaS REST APIs.

**Reporting service.** This one expects its token in the query string rather than a header, which calls for **Body parameter**, the type for tokens in the request body or query string. Had it used HTTP Basic authentication, **Basic** would have been the match.

**Salesforce.** Server-to-server OAuth has two credential types, **OAuth 2.0 JWT bearer** and **OAuth 2.0 client credentials**. Salesforce uses **OAuth 2.0 client credentials**.

**GitHub repository.** None of the custom connector credential types is the right route. Access to GitHub repositories comes through the Claude GitHub App, so the repository is set up there.